The largest / medium / small scale is a relative way of sizing a latency change in a Claude API application before that change has been timed. It exists so that an estimate does not look like a measurement. Figures in seconds come only from actual timing, so an untimed change receives one of the three labels and no number of seconds.